Hundreds of thousands of customers around the world, from startups up to enterprise organizations, use one company's tools to unify customer context and make growth easier and faster. The company is HubSpot, a large North American software business whose agentic customer platform serves marketing, sales and customer service teams. Its use of Claude is the subject of a customer case study that Anthropic publishes under the Claude Platform product.